Nadia maintains a terminal setup for her team and wants to reshape Claude's replies as they appear on screen in Claude Code. Before writing the script, she needs to know what data it will be handed.

The feature she needs is a MessageDisplay hook, which Claude Code runs while an assistant message streams. A command hook reads JSON on stdin. Alongside the common input fields that hooks receive, it gets five of its own: `turn_id` (the current turn's UUID), `message_id`, `index`, `final`, and `delta`, which holds the new text.

```json
{
  "session_id": "abc123",
  "transcript_path": "/Users/.../.claude/projects/.../transcript.jsonl",
  "cwd": "/Users/my-project",
  "hook_event_name": "MessageDisplay",
  "turn_id": "0c9e6a2f-7d41-4f4e-9a15-3f4f7c2b8d10",
  "message_id": "5b2a9c8e-1f63-4d8a-b7c4-9e0d2a6f1c3b",
  "index": 0,
  "final": false,
  "delta": "Here is the plan:\n"
}
```

Her script edits `delta` and uses the other four fields to tell which turn, message and batch it is handling.